Turn 1 of a tool use cycle with thinking, on the Claude API, has two input components and three output components. The input is the tools configuration and the user message. The output is a thinking block, a text response and a tool use request, which is Claude asking the application to run a tool. Each of the five components counts toward the context window, the text the model can reference while it generates a response. The three output components are all billed as output tokens.